**New to this! I got my first batch of organization users back, and `has_more` is true. What do I send to get the next batch, or to go back?**

The response from the Claude API's beta List Users endpoint, `GET /v1/organizations/users`, gives you both values. The `last_id` field is the last ID in the `data` list, and passing it as the `after_id` query parameter fetches the next page. The `first_id` field is the first ID in `data`, and passing it as `before_id` fetches the previous page.

If `last_id` were `user_01WxYzAbCdEfGhJkMnPqRsTu`, the next request would be:

```
GET /v1/organizations/users?after_id=user_01WxYzAbCdEfGhJkMnPqRsTu
```

To collect every member, repeat this with each new `last_id` until `has_more` is false.